**How a tailored role reaches a person**

A theater company on Claude Enterprise has custom roles for its production crews. A developer is writing a small directory tool that shows who has which custom role, and her first data model draws a line straight from each person to a role, all stored under the Claude Enterprise organization.

The model is missing a piece: the **group**. In Claude Enterprise, groups connect members to custom roles. Groups also belong to the parent organization, the level that normally comes with Claude Enterprise and holds the linked organizations.

She revises the model in two ways. Each member now links to a group, such as "lighting crew," and the group links to the custom role. The group records hang off the parent organization. She keeps a separate field for each member's one Claude Enterprise organization role, such as primary owner, organization owner, or user.